The channel lifecycle caveat for Claude Tag gateways is that an agent's identity is tied to its channel. Deleting and recreating a channel, even under the same name, creates a new agent with a new subject. In the gateway sample (anthropics/claude-tag-wif-gateway-sample), pinned mappings then stop matching with no other warning, while an organization mapping keeps working. To recover, read the new subject from the authorization log, where the recreated channel's first request is logged as `unmapped_subject`, confirm that it starts with your Subject prefix, and update `config.yaml`.